How Claude takes part in a Slack channel under Claude Tag is set on the channel and cannot be set on a workspace. If a workspace update includes a value for this setting, the update is refused, and if it sends null, nothing changes. A channel has four choices: `automatic`, `mention_only`, `always_awake` or `thread`. In the Anthropic Terraform provider they are the nested attributes of `reply_mode`, within `settings` on the `anthropic_beta_claude_tag_slack_channel` resource.